Consider a style-guide Skill in Claude Code that downloads its latest rules from a web address each time it runs. The bundled files may be honest and unchanged, yet the downloaded text is outside the bundle and might someday include malicious instructions. More generally, anything the Skill depends on externally can change over time, and such a change can compromise a Skill that was trustworthy before. For this reason external sources, and external URL fetching above all, rank as a particular risk among the security considerations for Agent Skills.